**`speed: "fast"` with Claude Fable 5.2**

`speed: "fast"` turns on fast mode. For Claude Fable 5.2 in Messages API requests on the Claude API, it works without the `fast-mode-2026-02-01` beta header that Claude Opus 5 uses for its research preview, and requests still sending the header continue to work. The setting has to be removed in Claude Managed Agents. Elsewhere, keep it only if the fast mode availability list includes the model you're moving to.